**Q: Catalyst by Zoho plugin for Claude: what tools come with it?**

Four tools appear on the Catalyst by Zoho listing in the Claude marketplace:

- `ZohoMCP_executeTool`
- `ZohoMCP_getFeatures`
- `ZohoMCP_getSchema`
- `ZohoMCP_listTools`

Every name starts with the prefix `ZohoMCP_`. The plugin is for Catalyst by Zoho, which the listing describes as a full-stack development platform for building web applications, APIs, automation workflows, and AI-powered software. According to the listing, the plugin helps developers use Catalyst services directly from their coding workflow, for tasks such as creating backends, managing databases and storage, and deploying applications.